**Q: Casing of `user_profile_id` across the SDKs? I keep mixing up Id and ID.**

For `POST /v1/organizations/external_storage`, the Admin API call that registers a bucket for Enterprise Frontier Safeguards (EFS), the spellings are:

- Python: `user_profile_id`
- Java: `userProfileId`
- PHP: `userProfileID`
- C# and Go: `UserProfileID`

Java is the one with a lowercase `d`, and PHP differs from C# and Go only in its first letter. Whatever the language, set it to the customer's user profile ID when you register a customer-held bucket. It ties the bucket to that customer and can't be added afterward.